At a recipe publisher, editors keep a house style guide covering measurements, headings and tone. A developer has uploaded it to Claude Platform as a reusable package and now needs to point the editing agent at it. Her first instinct is to type the package's name.

The package is a custom skill: expertise that an organization creates through the Skills API. In Claude Managed Agents, an entry for it in the agent's `skills` array has `type` set to `"custom"` and `skill_id` set to the skill ID from the Skills API, such as `"skill_abc123"`. Names in `skill_id`, like `"docx"`, are how pre-built Anthropic skills are referenced.

In TypeScript, through the beta agents interface:

```ts
const agent = await client.beta.agents.create(
  {
    name: "Recipe Editor",
    model: "claude-opus-5-6",
    system: "You edit recipes to house style.",
    skills: [
      { type: "custom", skill_id: "skill_abc123", version: "latest" },
    ],
  }
);
```